Critical errors in a newly built Claude Code plugin are to be addressed, and so are warnings that point to real problems, according to the plugin-dev creation workflow. Those errors and warnings come from a comprehensive validation of the plugin's security, components, naming, structure and manifest. That validation is the opening action of Phase 6, Validation & Quality Check, in the `/plugin-dev:create-plugin` command, and it is carried out by the plugin-validator agent.